**Why would Anthropic care which AWS account my Bedrock requests come from? Isn't the user profile ID unique enough?**

On Amazon Bedrock, the ID alone doesn't do the job. Anthropic can tie the user profile IDs on a request to your user profiles (the records for your end customers) only when the AWS account sending it is linked. From an unlinked account, the programs that apply to a user profile don't take effect on those requests.

The same holds for Claude Models on Google Cloud (Google managed), where the thing you link is the Google Cloud project. Link each account or project that sends user profile IDs. Plan it first, though: you can't unlink one yourself, and linking can end access that Anthropic already gave it.